The `bedrock` extra of the `anthropic` Python package provides support for Claude in Amazon Bedrock, the Messages API on the `bedrock-mantle` endpoint. It is named in square brackets at install time:

```bash
pip install -U "anthropic[bedrock]"
```

After that, the client class is imported from `anthropic` itself and given a region:

```python
from anthropic import AnthropicBedrockMantle

client = AnthropicBedrockMantle(aws_region="us-east-1")

message = client.messages.create(
    model="anthropic.claude-opus-5-5",
    max_tokens=1024,
    messages=[{"role": "user", "content": "Hello, Claude"}],
)
```

The AWS account needs Amazon Bedrock model access enabled for the model being called.